"Couldn't sign in with Microsoft. Something went wrong." is the message Claude for Intune shows when sign-in seems to work and the app then returns to the sign-in screen. Claude for Intune is the managed version of Claude for iOS for Enterprise organizations using Microsoft Intune. A one-time occurrence calls for another attempt on a stable connection. A failure on every attempt is fixed in the Intune or Microsoft Entra setup. Admins should check both causes, no app-protection policy applying and missing admin consent, since fixing one can reveal the other.